**Restarting a background session gives "could not be resolved on disk". Trust problem or something else?**

The message belongs to Claude Code's `Workspace not trusted` family of background session errors, but it names a different cause. `<path> could not be resolved on disk` means that Claude Code looked for the session's directory and didn't find it. Since v2.1.281, this is also the wording you see when the directory was already gone before you started the session.

To recover, recreate the directory at the path in the message, or begin a new session from a directory that exists.